# Decision guide: where to put the `*` in a Claude Code Bash rule

Write out the command that Claude Code should run without asking, then replace the parts that vary with `*`. Claude Code matches everything ahead of the first `*` as written, so the position of that first wildcard sets how narrow the rule is. The subcommand is the word that determines what a program does, such as `log` in `git log --oneline main`.

**Do you want one subcommand with any arguments?** Place the `*` after the subcommand. `Bash(git log *)` permits `git log` commands only.

**Do you want one subcommand with a fixed ending?** Use a middle wildcard, still after the subcommand. `Bash(git log * main)` matches `git log --oneline main`, `git log -5 main` and `git log --output=<file> main`. It leaves out `git log main` and `git push origin main`.

**Do you really want the whole program?** `Bash(git *)` allows every git command, not a subset.

**Are you considering a `*` before the subcommand?** Avoid it. An allow rule such as `Bash(git * main)` draws a startup warning from Claude Code.

**Are you considering a `*` at the very start?** It stands in for the program itself. `Bash(* --version)` accepts any program, from `node --version` to `bash -c 'echo hi' --version`, yet `node -v` doesn't match.

**Should a space precede the final `*`?** Include it when you mean one program or word. `Bash(ls *)` matches `ls -la` and `ls` and excludes `lsof`. The unspaced `Bash(ls*)` matches `lsof` too.